A volunteer at a genealogy society connects the society's brand-new Claude organization to an archive-transcription app. The approval goes through, yet minutes later every attempt to transcribe a parish register is still rejected. The app's developer rereads the request code and finds nothing wrong.

The app uses Linked billing, the Claude API beta in which requests naming a customer's user profile, with `bill_to` set to `"user_profile"`, are charged to that customer's organization. The clue is in `error.details.error_code` on the `/v1/messages` response, which here reads `user_profile_not_billable`.

This code can mean that the linked organization can't be billed, and one example is an organization with no billing set up. The developer's first step is to ask the society whether billing is configured for its Claude organization. Missing billing is one possible cause, so keep investigating if it turns out to be in place.